`claude_project_id` is the only path parameter of Get Project Tags, a Claude Admin API endpoint in beta for eligible Claude Enterprise organizations. It is a string holding the ID of the project, and callers should treat it as opaque. The project tags endpoints offer no listing of projects, which means the ID must come from somewhere else before the call is made.

```
GET /v1/organizations/apps/projects/{claude_project_id}/tags
```